Dispatchers at a freight company read route briefings that Claude submits through a tool, and each briefing pops up only after a long pause. The desktop console calls Claude through Amazon Bedrock (bedrock-runtime), while the mobile app for drivers uses Amazon Bedrock. The lead developer wonders whether a speedup would reach only one of them.

It reaches both. Fine-grained tool streaming, which forwards tool input in fragments without server-side buffering or JSON validation, is supported with the Messages API on Amazon Bedrock and on Amazon Bedrock (bedrock-runtime), for all models. Its status is stable on each.

In both apps, the briefing tool's definition gains `"eager_input_streaming": true` and the request enables streaming. The first fragment of a large parameter then arrives sooner. Each client should accumulate fragments, guard the JSON parse, and check whether the stop reason is `max_tokens`.